Caseworkers at a benefits office complain about having to sign in again partway through long shifts. Their tenant administrator, Samuel, extends the overall cap on sessions, yet people who signed in that morning are still cut off at the old time.

The cap is **Maximum session length** on the Claude for Government Config page, and its timing depends on the direction of the change. Raising or removing the maximum applies to new sign-ins only, so the caseworkers get the longer limit at their next sign-in.

Tightening works differently. Lowering the maximum session length, or setting one for the first time, also reaches members who are already signed in. It takes up to one idle timeout period, the length set by **Session idle timeout**, to do so. If Samuel later shortens the cap, current sessions are affected as well.